Getting past the format check is not the same as being recognized. An application calling Claude from an AWS account might fix a malformed end-customer identifier, watch the `400` disappear, and conclude that attribution now works. The error going away doesn't establish that the value matches any profile the company created. That is how Amazon Bedrock handles the user profile ID: it rejects malformed IDs on the requests that can carry an ID, while its successful responses give no confirmation of a match.